**Desktop extensions as an enterprise MCP deployment path**

Desktop extensions, the installable packages that run Model Context Protocol (MCP) servers locally for Claude Desktop, let organizations deploy enterprise-grade MCP implementations. The deployment comes with fine-grained admin controls. One example is the desktop extension allowlist, through which organization owners decide which extensions their users have access to.